**Handover note for a new Claude Enterprise administrator**

These are the requests that an administrator of a Claude Enterprise organization can expect, with the resource that answers each.

Questions about who can do what start with roles. Claude Enterprise gives members one of four permission levels, named Primary Owner, Owner, Admin and User, and the level sets the member's baseline permissions. Members are invited, removed and given roles from the admin console.

Requests for more capacity concern usage credits. Buying credits and tracking them are administrator tasks, and so is reviewing the requests that members submit when they want more.

A request for a copy of the organization's data calls for the export feature. Claude Enterprise supports exporting organization data in bulk, whether for backup, migration or compliance.

Anyone who asks for evidence of Anthropic's security practices should be sent to the Anthropic Trust Center. Its contents include pen test reports (the results of penetration testing), compliance documentation and certifications, namely SOC 2 Type II and CSA STAR.

Healthcare configuration is a separate topic. Anthropic offers HIPAA-ready Enterprise plans for it. The related contract is the Business Associate Agreement, or BAA, which an organization can request and execute with Anthropic.

Two of these are easy to confuse. A bulk export produces the organization's own data, while the Trust Center provides Anthropic's certifications and reports.